If Claude Code refuses to start while an API key, a token or `apiKeyHelper` is configured, one cause is that managed settings require a sign-in. From release 2.1.284, dated September 28, 2026, the startup message identifies which credential is being used, its location, and the way to remove it. The managed settings behind this refusal are `forceLoginMethod` and `forceLoginOrgUUID`.